**Declare the whole MCP tool list, or a subset?**

*Server has 40 tools. Agent needs two. Declare all 40 anyway?*

Declare the two. When you expose MCP tools as custom tools (tools your code runs) on a Claude Managed Agents (beta) agent, every wrapped tool's name, description, and results become untrusted input in the model's context. Limit the declarations to tools you intend the agent to use. In Python, with `mcp_session` as your initialized MCP `ClientSession`:

```python
WANTED = {"get_invoice", "list_invoices"}
listed = await mcp_session.list_tools()
custom_tools = [
    {
        "type": "custom",
        "name": tool.name,
        "description": tool.description or tool.name,
        "input_schema": tool.inputSchema,
    }
    for tool in listed.tools
    if tool.name in WANTED
]
```

Custom tools default to `always_allow`, unlike the MCP toolset's `always_ask`, so add a `permission_policy` to each one as well.